# Memory in Claude Managed Agents: stores, memories and versions

Memory in Claude Managed Agents (beta) is arranged in three layers, and each step down offers fewer operations than the one above.

The outer layer is the memory store. In the Python and TypeScript SDKs it lives at `client.beta.memory_stores` and has six methods: `create`, `retrieve`, `update`, `list`, `delete` and `archive`. That full set puts stores in the same group as environments, sessions, vaults and credentials, all of which can be either deleted or archived. Agents and session threads fall outside that group, since they offer `archive` and lack `delete`.

One level down, `memory_stores.memories` addresses the memories inside a store. It keeps five of the six methods and drops `archive`, so `delete` is the way to remove a memory.

The innermost layer, `memory_stores.memory_versions`, addresses versions of memories. Its methods are `list`, `retrieve` and `redact`. A version can be neither deleted nor archived.

| Layer | Go path under `client.Beta` | `delete` | `archive` | `redact` |
| --- | --- | --- | --- | --- |
| Store | `MemoryStores` | yes | yes | no |
| Memory | `MemoryStores.Memories` | yes | no | no |
| Version | `MemoryStores.MemoryVersions` | no | no | yes |

Memory also differs at the HTTP level. Agents, environments, sessions, vaults, deployments and deployment runs are called with `anthropic-beta: managed-agents-2026-04-01`, whereas memory store endpoints take `anthropic-beta: agent-memory-2026-07-22`. The second value replaces the first. A memory store request that carries both is rejected with a 400.

SDK users get the right value automatically: calls on `client.beta.memory_stores.*` go out with the memory value, and calls on the other resources go out with the general one, with no header code in the application.